**If the sweep can't finish a contract, that document just drops out of the answer, right?**

No. In the Contract Reasoning skill of Anthropic's experimental Claude for Healthcare plugin, the sweep is the pass in which `sweep.mjs` runs toolless `claude -p` extractions over the contracts. Documents that `sweep.mjs` can't finish fall to reader agents, and the coverage gap check is how they get there. The readers then rescue those documents.

The skill's README notes a limit on this rescue pass: recall misses are invisible to it. It picks up unfinished documents, but no downstream pass can recover a fact that an extraction read past and never recorded.